An engineer building a research agent on Claude Platform splits one long conversation into several helper agents and expects them to reuse the already processed history cheaply. Some do and some pay full price. Anthropic names three practical constraints on Claude's prompt cache, the saved processed state of a prompt's opening portion. It is pinned to a specific model. Cache reads must be byte-exact across the full span of the prompt. And the cache has a limited time-to-live (TTL). For forks, the consequence is that subagents and conversation branches share the parent's cache only when the fork's prefix is byte-identical, on the same model, and using the same effort. To find the helpers that miss, he can check whether any of them edits the prefix, runs on a different model, or sets a different effort level.